**A teammate told me that cancelling a Ralph loop also shows how many rounds in it was. I'd like to know that before I restart with a better prompt. Were they right?**

They were. When the file `.claude/ralph-loop.local.md` exists, the cancel-ralph command of the Ralph Loop plugin for Claude Code gives Claude three steps, in this order. Claude reads the file to get the current iteration number from its `iteration:` field. It then removes the file through Bash:

```bash
rm .claude/ralph-loop.local.md
```

Finally it reports "Cancelled Ralph loop (was at iteration N)", with N replaced by the value it read. If the field held 7, for example, the report would be "Cancelled Ralph loop (was at iteration 7)". An iteration is one pass of the loop, in which the same prompt is fed back to Claude.